A paralegal is combing a long master agreement for any sign that an AI vendor's promises also bind the companies it relies on. She does not know what such wording usually looks like.

This wording is called flow-down language, and the `vendor-ai-review` skill in Anthropic's claude-for-legal repository lists phrases for Claude to look for in the contract:

- "subprocessor obligations no less protective than"
- "flow-down of data commitments"
- "back-to-back terms"
- "Provider shall ensure that its subprocessors are bound by"
- "equivalent obligations"

The search is the first step of the skill's flow-down test. It matters because a commitment from the application vendor means nothing if the model provider's terms say otherwise and the commitment was never passed down. What the search finds decides the next step: language that is present gets quoted and verified, and missing language prompts a redline.